# Questions and answers: voice agents, chat agents and prompt caching on the Claude API

**Why does a phone agent care about a different number than a chat agent?**
A caller hears nothing until the agent starts responding, so a conversational voice product needs near-real-time latency and tunes for time to first token (TTFT). A chat window can signal that work is under way, and its user wants the complete result. The Claude Cookbook's latency optimization notebook (November 2, 2026) therefore tunes its chat agent for time to last token (TTLT), the time to receive the entire response, and accepts a slightly longer wait.

**Where does prompt caching fit?**
It belongs to input token management, one of the notebook's levers for improving latency. Caching keeps the API from reprocessing an identical prefix, such as a manual that opens every request.

**How is a system prompt cached?**
Add a breakpoint, `"cache_control": {"type": "ephemeral"}`, to a content block. For the system prompt, send `system` as a list containing a text block in place of a string. In the `anthropic` Python SDK:

```python
def cached(block):
    return {**block, "cache_control": {"type": "ephemeral"}}

message = client.messages.create(
    model=model,
    max_tokens=16_000,
    system=[cached({"type": "text", "text": manual})],
    messages=[{"role": "user", "content": question}],
)
```

**How can I tell whether the cache was used?**
Every reply carries a `usage` object with four counts: `input_tokens`, `output_tokens`, `cache_creation_input_tokens` for writes and `cache_read_input_tokens` for reads.

```python
written = message.usage.cache_creation_input_tokens or 0
read = message.usage.cache_read_input_tokens or 0
```

**What is `or 0` doing there?**
It makes an empty cache field count as zero, so later sums and medians receive a number.